Having uploaded her bakery chain's logos and guidelines, Noor wants proof that Claude picked up the look before she shows anyone. What she built is a Claude design system (in beta on Pro, Max, Ultra, Team and Enterprise plans), a reusable record of brand colors, type and components.

It appears in her + > Design system menu as soon as it has content saved in it. To test it, she asks for an ordinary deck and says nothing about the brand. If the deck looks like her company, the design system is working.

Suppose the result is close to the brand but not right. Noor then gives Claude more examples: finished decks, product screenshots, or a sync from her code if the brand exists there. After that she tells Claude exactly what to change.